**Q: Zoom Virtual Agent work that touches Contact Center or backend scripts: which other skills get pulled in?**

The `build-zoom-virtual-agent` skill in the partner-built Zoom plugin for Claude (GitHub repository anthropics/knowledge-work-plugins) has a routing guardrail for both cases. Each rule tells Claude to chain, meaning to use another of the plugin's skills together with this one.

When the user is implementing Contact Center app surfaces inside the Zoom client, Claude is told to chain with the contact-center skill, `../contact-center/SKILL.md`. When the user needs backend knowledge-base CRUD (create, read, update, delete) or automation scripts, Claude is told to chain with two skills: rest-api, at `../rest-api/SKILL.md`, and oauth, at `../oauth/SKILL.md`.